A teacher working from a lesson plan should never have to stop and look up an acronym. For that reason a bare abbreviation like "SEP" is replaced by its full form, "Science and Engineering Practice", and framework names in general are written out in all documents meant for the teacher. The requirement is part of the output contract that `k12-lesson-plan-creation`, one of the skills included with Claude for Teachers, applies to its documents.